**Code review: a preserved-thinking report handler in Python**

A teammate submitted this handler for Claude Messages API responses from Claude Fable 5.1, a model that checks replayed `thinking` blocks against the conversation that produced them. `body` is the parsed JSON of a non-streamed response.

```python
def report(body):
    for entry in body.get("input_transformations", []):
        if entry["type"] != "thinking_dropped":
            raise ValueError("unexpected type")
        print("history bug at", entry["path"])
```

**Absent is not empty.** The default `[]` hides a difference. With the beta header `thinking-binding-controls-2026-08-01`, `[]` means nothing was dropped and nothing failed. Without the header the field is missing and drops go unreported.

**A second type exists.** `thinking_mismatch_allowed` marks a block that failed the prefix check on a request that received no error, for example on Claude Fable 5.1 with `prefix_mismatch_behavior` unset. That block reached the model unchanged and was billed.

**Unknown values must not raise.** Future checks add types and reasons; ignore them.

**Not every drop is a history bug.** Only `prefix_binding_mismatch` says your history changed. `model_binding_mismatch` follows a switch to a model that cannot read the block, and `organization_binding_mismatch` concerns a block sent by another account (Claude Fable 5.2, Claude Mythos 5.2, Opus 5.6, Sonnet 5.5+, Claude Haiku 5.5).

```python
TYPES = {"thinking_dropped", "thinking_mismatch_allowed"}
REASONS = {"prefix_binding_mismatch", "model_binding_mismatch",
           "organization_binding_mismatch"}

def report(body):
    entries = body.get("input_transformations")
    if entries is None:
        print("no report in this response")
        return
    for entry in entries:
        if entry.get("type") not in TYPES or entry.get("reason") not in REASONS:
            continue
        print(entry["type"], entry["reason"], entry["path"])
```